**Q: I often work on questions that touch several jurisdictions at once. Am I right that Legora sorts its research results by jurisdiction?**

Yes, that is what Legora's Claude Marketplace listing says. Legora is a legal work platform powered by Claude, and its listing describes the legal research capability this way: "Search across regulatory sources and case law, and get findings organized by jurisdiction." So the search covers two kinds of material, regulatory sources and case law, and the findings come back arranged by jurisdiction. Legal research is the first of four capabilities that the listing names, followed by contract review, due diligence and drafting.